A default model, efficient mode and the model router can each be changed by an administrator for an entire organization or for one role. Claude's compliance activity feed, read with `GET /v1/compliance/activities`, logs these changes as `org_model_default_updated`, `org_model_low_agentic_mode_updated` and `org_model_router_updated`. To tell an organization-wide change from a role-level one, check `principal_type`: `"org"` marks the former, `"rbac_role"` marks the latter, and `"unspecified"` is also possible. The ID of that organization or role is in `principal_id`.